A site reliability engineer, Jonas, has inherited years of configuration and wants to review the oldest notification URLs first. His current workaround fetches the organization's webhook endpoints from the Claude API and reverses the array in his own code.

The reversal is unnecessary. The beta call `GET /v1/organizations/webhooks` has an optional `order` query parameter that sorts by `created_at`, the time at which each endpoint was created. It takes two values, `"asc"` and `"desc"`. Leaving it out gives `desc`, which puts the newest endpoints first. For oldest first, Jonas sends `asc`:

```bash
curl "https://api.anthropic.com/v1/organizations/webhooks?order=asc" \
    -H 'anthropic-beta: webhooks-2026-10-07' \
    -H "Authorization: Bearer $ANTHROPIC_API_KEY"
```

The request returns `404` if the `webhooks-2026-10-07` header is missing or if Anthropic has not turned the feature on for his organization.